**I tried to remove a marketplace in our dev container and got an error mentioning some seed directory. I only want one plugin turned off.**

That marketplace comes from a seed, a plugins directory built ahead of time and supplied through `CLAUDE_CODE_PLUGIN_SEED_DIR`. Claude Code treats seed marketplaces as read-only. It never writes to the seed, and it forces `autoUpdate` off for them. Running `claude plugin marketplace update <name>` on one fails, as does `remove` without `--scope`, and the failure message names the seed directory, which is what you saw.

Removing the marketplace is the wrong tool for opting out. When the repository's settings are what enable the seed plugin, turn it off with `claude plugin disable`. A plugin force-enabled in managed settings is different: disabling it at your own scope doesn't stop it from loading.